**Why Cloud Logging may show no Anthropic activity on a key**

If Cloud Logging holds no record of Anthropic using a Google Cloud KMS key supplied for Claude's customer-managed encryption keys (CMEK), a default setting is worth checking. The logs that capture this use start out disabled, and enabling them is listed among the Google Cloud prerequisites for CMEK. They are the Cloud KMS Data Access audit logs, and both Data Read and Data Write should be on.